An online school has been configuring Claude in its Slack channels with a script that calls the Claude Tag API directly. A developer is porting the script to Terraform and intends to paste each request body into a resource block, field for field.

A straight copy won't suit every setting. Those that are objects in the Claude Tag API (beta, Claude Enterprise organizations only), such as `guest_policy`, take a different form in the Anthropic Terraform provider.

The Terraform Registry entry for `anthropics/anthropic`, at https://registry.terraform.io/providers/anthropics/anthropic/latest/docs, lists each resource's arguments and attributes. Before writing `guest_policy` into `anthropic_beta_claude_tag_slack_channel` or `anthropic_beta_claude_tag_slack_workspace`, the developer should look up the Terraform form there.